An elevator-maintenance firm has edited its config to bring back the normal cleanup period for idle session files and plans to apply it at lunchtime, while inspection agents are busy.

On a Docker Compose deployment of self-hosted Claude Managed Agents, applying the workspace retention value stops the sandboxes that are running, which would interrupt those agents. When ready, the developer works in the Compose directory of the release that is running, in a terminal where `ANTHROPIC_API_KEY`, `ANTHROPIC_AUTH_TOKEN`, `ANTHROPIC_BASE_URL` and `CMA_SANDBOX_WORKSPACE_KEEP` are all unset. `COMPOSE_FILE` is exported there if the stack uses it. Then:

```
docker compose up --build -d
```

A Kubernetes deployment applies the value differently: from the top directory of the running release's archive, run `helm upgrade` for the sandbox chart with that release's values files.